**The Claude CMEK policy names the same Anthropic role twice. Looks like a copy-paste slip, so why not one statement?**

The two statements differ in their conditions. In the AWS KMS key policy for Claude's customer-managed encryption keys (CMEK), both name `arn:aws:iam::915198916910:role/anthropic-cmek-client-us`, but only the first is tied to your Anthropic organization ID:

```json
{
  "Sid": "AllowAnthropicCMEKCrypto",
  "Effect": "Allow",
  "Principal": {
    "AWS": "arn:aws:iam::915198916910:role/anthropic-cmek-client-us"
  },
  "Action": ["kms:Encrypt", "kms:Decrypt"],
  "Resource": "*",
  "Condition": {
    "StringEquals": {
      "kms:EncryptionContext:anthropic:org_uuid": ["<ORGANIZATION_UUID>"]
    }
  }
},
{
  "Sid": "AllowAnthropicCMEKDescribe",
  "Effect": "Allow",
  "Principal": {
    "AWS": "arn:aws:iam::915198916910:role/anthropic-cmek-client-us"
  },
  "Action": "kms:DescribeKey",
  "Resource": "*"
}
```

`AllowAnthropicCMEKCrypto` permits `kms:Encrypt` and `kms:Decrypt` only when the request's encryption context carries your organization UUID. `AllowAnthropicCMEKDescribe` grants `kms:DescribeKey` unconditionally. Keep them as two statements, and keep the condition on the first, since verification fails without it.